Rogo, an AI platform for finance, describes itself as a model-agnostic business. It runs dedicated testing of each model's performance across core financial workflows and dynamically routes tasks to the systems that perform best for a given job. According to Head of Product Strib Walker, its evaluation framework goes beyond raw financial intelligence: it places strong emphasis on artifact creation and assesses not only correctness but also the structure, clarity, and usability of generated outputs.